**Four mistaken beliefs about mixed-model teams in Claude Managed Agents (beta)**

In a multiagent session, a coordinator agent delegates to the agents in its roster, the list under `subagents` in its `multiagent` block. These misreadings concern a roster that pairs a large coordinator model with a small worker model.

**"Everything in the session is billed at the coordinator's price."** A worker's tokens are charged at the rates of the worker's own model. When a coordinator on `claude-opus-5-6` delegates to a worker on `claude-haiku-5-5`, the worker's tokens cost Claude Haiku 5.5 rates. The roster entry is only a reference to the worker agent, which runs on its own `model`, `system` and `tools`.

**"The worker should get the full toolset, just in case."** A low-cost worker is meant to be narrow. It gets a focused `system` prompt and only the tools that its job calls for.

**"Once there is a cheap worker, it can write the final report too."** The labor is divided the other way. Planning, checking and synthesis stay with the large model, and the small model does the bulk reading.

**"An amount of `"25"` caps the session at $25."** The `amount` is a string counted in cents. A $25.00 limit is written as follows in the Python SDK, where `lead` is the coordinator agent and `env` an existing environment:

```python
session = client.beta.sessions.create(
    agent=lead.id, environment_id=env.id, async_tools={"type": "enabled"},
    budget={"type": "limit", "max_list_cost": {"amount": "2500", "currency": "USD"}},
)
```

Workflow runs, which the coordinator starts for work with many pieces, are not exempt. They count against the same cap.